### Letting customers approve Linked billing from inside our app

*Our dashboard needs a spot where a customer can approve Linked billing. Does Anthropic give us a standard control for that, or do we design our own?*

There is a standard one. Claude Platform OAuth provides the Linked billing button, a link styled as a button that carries the Claude logo and the words **Link your Claude organization**. Set its `href` to the route on your back end that starts the approval. Anthropic's sample uses `/claude/billing/link`:

```html
<a class="claude-button" href="/claude/billing/link">
  <!-- the Claude logo goes here as an inline <svg> -->
  Link your Claude organization
</a>
```

The element needs the Claude button CSS as well. Claude Platform OAuth is a Beta Service, so its endpoints, parameters and behavior can change during the beta, and it might not be suitable for production use.